**Q: We reach Claude through cloud providers. I figured fallback credit was limited to Anthropic's direct API. Is that so?**

It reaches further than that. Fallback credit, which discounts a retry on another model by means of a token returned with a refusal, is offered in beta on each of these platforms:

- Claude API
- Amazon Bedrock
- Amazon Bedrock (bedrock-runtime)
- Claude Platform on AWS
- Claude Models on Google Cloud (Anthropic managed)
- Claude Models on Google Cloud (Google managed)
- Microsoft Foundry

The beta identifier is `fallback-credit-2026-07-01`, sent on the first request and on the retry, and the feature works only with the Messages API. One platform difference matters: Amazon Bedrock and the Google managed option have no workspaces, so the token is tied to your caller identity.